Mei-Ling juggles three engagements in a day and, before asking for a draft, wants to be certain which client the assistant thinks she is working on. She goes looking for a hidden settings file and finds none.

There is no separate state file. In the privacy-legal plugin of Anthropic's claude-for-legal repository, the `Active matter:` line under `## Matter workspaces` in the practice-level CLAUDE.md is the single source of truth for which matter, meaning which client or engagement, is active.

Two subcommands of the matter-workspace skill set that line on request. Running `/privacy-legal:matter-workspace switch <slug>` edits it to name the chosen matter. Running `/privacy-legal:matter-workspace none` detaches from every matter and sets the line to this value:

```
none — practice-level context only
```

Mei-Ling can open CLAUDE.md and read that one line to see where she stands.